An eval of a Claude app may score a case as pass or fail, as a single numeric value, or on several named metrics at once. In the `/claude-api build-eval` layout, all three outcomes are stored in one place on the `results.jsonl` row: the `grade` field, as a bool, a number or a `{metric_id: number}` dict respectively. When a judge model grades against a rubric, explanatory text for each metric can be added in an optional neighboring field, `explanation: {metric_id: str}`.